The message `Plugins from ~/.claude/skills/ are blocked by your organization's managed settings` means that a managed marketplace allowlist lacks the `skills-dir` source, or that a blocklist names it. It is one of the common refusals from `claude plugin init` in Claude Code. Others are passing `--with` a component value it doesn't know, and targeting a location that already has a scaffold without adding `--force`. In each case the exit code is `1`, no files are written, and the reason is stated.